**A Monday list of prospects, asked for in ordinary words**

Tomás is a sales representative at a logistics software company. Every Monday he wants the promising businesses that looked at the company's site, the pages they read and someone to contact at each.

With Leadfeeder connected to Claude, he can request this in plain language. Leadfeeder is a service that, by its own description, shows which companies visit a website and how well they fit the ideal customer. Its listing names five kinds of request: finding right-fit companies showing interest this week, seeing what they viewed, enriching them with the right contacts, building and tagging lists, and checking usage. Tomás could begin with "Which right-fit companies showed interest this week?", continue with "What did they view?", then ask for contacts, a tagged list and his usage.